**Which self-hosted session traffic starts outside your network?**

An operator who hosts Claude Code runners inside a company network might expect every tool call to start on those machines. One category does not: calls that pass through `api.anthropic.com` because Anthropic makes them from its own infrastructure. Those are calls to connector tools, meaning claude.ai connectors like Slack, Linear, and GitHub. The runner is not their origin, even though the session itself executes there. The behavior applies to Claude Code self-hosted environments (public beta, Team and Enterprise plans).